**Briefing: the Together AI Skills plugin**

Together AI Skills is a plugin listed in the Claude marketplace at claude.com/marketplace/plugins/togetherai-skills. It provides Agent Skills, the listing's name for what the plugin delivers, and those skills target one platform: Together AI.

The listing describes the plugin's scope at two levels of detail. The first is a broad statement of eight areas, given in its one-line summary: "Agent Skills for Together AI platform — inference, training, embeddings, audio, video, images, function calling, and infrastructure".

The second level is a list of specific Together AI capabilities that the plugin covers:

- serverless chat completions
- image and video generation
- fine-tuning
- batch inference
- evaluations
- sandboxes
- dedicated endpoints
- GPU clusters

The two lists overlap without matching item for item. Images and video appear among the broad areas and return in the detailed list as image and video generation. Inference is a broad area, and batch inference is a named capability. Embeddings, audio and function calling, by contrast, are named only among the eight areas, while evaluations and sandboxes are named only among the specific capabilities. A full picture of Together AI Skills therefore takes both lists together.

The marketplace entry also carries a "View source" link to the plugin's source.